**Is `web_search_20250305` gone?**

*An older project of mine declares `web_search_20250305` on the Claude API. Newer examples all show 2026 dates, so I figured my version was removed. Do I have to change it?*

That version is still available. What it lacks is dynamic filtering, the feature in which Claude writes and executes code to filter search results before they reach the context window, improving accuracy and token efficiency.

If you want that filtering, move to `web_search_20260209` or a later version, on Claude 4.6 and later models (Fable and Mythos included). For example:

```json
{ "type": "web_search_20260318", "name": "web_search" }
```

Staying on `web_search_20250305` gives you web search without the filtering step.